**Questions from users: Claude Desktop managed with the Enterprise Admin Console**

These answers are for people whose organization runs Claude Desktop 3P and manages it in the Enterprise Admin Console, which Anthropic hosts.

**How do I get my organization's settings?**
Open Claude Desktop and sign in with your work email address. The app downloads the settings that apply to you. When it shows "Your organization's Claude settings have changed. Restart to apply them.", click **Restart**.

**I see Switch and restart. Which button do I use?**
You may see **Switch and restart** if you belong to another Claude organization. Click it in place of **Restart**.

**The app wants a second sign-in. Is that expected?**
It can be. If the app asks, sign in to your inference provider or gateway. The inference provider is the service your organization chose to handle model requests.

**Where do my prompts and files go?**
Claude Desktop sends every model request to your organization's inference provider, so prompts, responses, and files go there. Anthropic holds the organization's user list and the settings your administrators save.

**Can a coworker and I use one computer login?**
Each of you should have your own. Members who share a computer login see each other's conversations.

**For administrators: can I send these steps out right away?**
Run through the sign-in, restart, and provider sign-in on a test device first, and send the steps to users after that.